`zoom-rest-api` and `zoom-meeting-sdk` (Linux) are the two skills that the Zoom plugin's Meeting SDK Bot (Linux) guide lists as required. The first gets the meeting schedule and retrieves the OBF token, with which the bot joins "on behalf of" a user. The second joins the meeting, controls recording and accesses raw media. The Zoom plugin is a partner-built Claude plugin in anthropics/knowledge-work-plugins.